**Your tool has been asked to run; what gets sent back?**

Two things travel in the follow-up request when code execution calls a custom tool on the Claude API: the tool's output and the id of the container. The output goes in a user message limited to `tool_result` blocks. The id is mandatory, since the API refuses the request without it. In the Anthropic Go SDK, the pending programmatic call that triggers all this is a `ToolUseBlock`, and the id is wrapped like so:

```go
container := anthropic.MessageCreateParamsContainerUnion{
    OfString: anthropic.String(response.Container.ID),
}
```